**Polling an MCP task until it is terminal**

To follow a Model Context Protocol task to its end, a client can query it, report its status, pause and repeat, requesting the result only once the task is terminal. The pause uses `pollFrequency`, the task's suggested polling interval in milliseconds, and falls back to a default when that field is absent.

```typescript
do {
  task = await this.protocol.getTask(this.taskId);
  await onTaskStatus(task);
  await sleep(task.pollFrequency ?? DEFAULT_POLLING_INTERNAL);
} while (!task.isTerminal());
return await this.protocol.getTaskResult(this.taskId);
```

The loop is `taskHandler` from SEP-1686 (2025-10-20), non-normative TypeScript-style pseudocode for the v1 SDKs that illustrates the experimental tasks feature of the `2025-11-25` specification.